Launch → Explore → Discuss → Synthesize → Exit Ticket is the lesson sequence that Anthropic's `k12-lesson-plan-creation` skill prescribes for math. Its math reference branches on whether the teacher's use of Illustrative Mathematics (IM) is confirmed, but both branches use these five phases. The IM-confirmed branch says to use the sequence exactly, and the other branch labels it problem-based. The reference also tells Claude to keep overall timing and the timing of each part realistic and not to overload the lesson.